**Q: Which domain does Claude Desktop's built-in web search call? And does picture search need anything extra?**

It depends on the search provider of your built-in `websearch` server. When built-in web search is configured in Claude Desktop on third-party (3P), allow the matching host on your perimeter firewall: `api.search.brave.com`, `api.tavily.com`, `api.exa.ai`, or the host of your `customUrl` if you set one.

Image search with Brave does need one more entry, `imgs.search.brave.com`, in addition to `api.search.brave.com`. For the hostnames spelled out here, traffic is HTTPS on port 443.